Bridge inspection write-ups can run very long, and an engineering firm's review tool sends them to Claude Opus 4.5 on Amazon Bedrock (bedrock-runtime). Today the tool cuts every report at a fixed page number. The developer would like a real measurement, and one that survives a move to another Opus model.

Token counting gives the number of input tokens in a message before it is sent. On Amazon Bedrock (bedrock-runtime), it is available for the Messages API through Amazon Bedrock's `CountTokens` API, and two Opus models support it there: Claude Opus 4.6 and Claude Opus 4.5. The tool can therefore count with Claude Opus 4.5 now and keep counting after a switch to Claude Opus 4.6. No other Opus model is supported for counting on that platform; the remaining two supported models are Claude Sonnet 4.6 and Claude Haiku 4.5. Each count is an estimate.